`permissions.defaultMode` sets the permission mode that Claude Code sessions start in, meaning which actions Claude can take without asking. The VS Code extension reads it from managed settings or `~/.claude/settings.json`, ranked below `claudeCode.initialPermissionMode` and the mode last picked in the mode indicator. Before Claude Code v2.1.283, the extension's use of this key was narrower: it applied only on Pro, Max, Ultra, and Team plans, and only in sessions that fetch feature flags.